**`thinking_budget` goes with `thinking: enabled`**

`thinking_budget` is a token count that a self-hosted Claude Managed Agents server sends along when the thinking mode is `enabled`. The mode comes from the `thinking` field, which has two values, `enabled` and `adaptive`, and names the thinking mode the server requests from the model. Both fields are written in a model's entry under `models.settings`, the file-only setting that changes or adds catalog models by model ID.